**Color and backgrounds in the `<frontend_aesthetics>` prompt**

Anthropic's `<frontend_aesthetics>` snippet, a sample system prompt for better frontend design from Claude models such as Claude Opus 4.5 and Claude Opus 4.6, devotes one item to color and theme:

```text
- Color & Theme: Commit to a cohesive aesthetic. Use CSS variables for consistency.
Dominant colors with sharp accents outperform timid, evenly-distributed palettes. Draw
from IDE themes and cultural aesthetics for inspiration.
```

A separate item handles backgrounds. It steers the model away from defaulting to solid colors and toward atmosphere and depth, built with layered CSS gradients, geometric patterns, or contextual effects that match the overall aesthetic.